**Q: Aren't timeout and retry settings baked in once the Claude client is constructed in Python? I was told the only way to vary them is a new client.**

That advice misses a second level. The Anthropic Python SDK lets you set `timeout` and `max_retries` on the client, and also for one call through `with_options()`.

```python
import anthropic

# Client level
client = anthropic.Anthropic(timeout=20.0)

# Single call
client.with_options(timeout=5.0, max_retries=5).messages.create(
    model="claude-opus-5-6",
    max_tokens=1024,
    messages=[{"role": "user", "content": "Hello"}],
)
```

`with_options()` overrides the settings without mutating the client. After the call above, `client` keeps its 20-second timeout and the default of 2 retries. Use the client level for values that most requests share, and the per-call form for exceptions.